A `permission_error` whose message opens with "Missing required scopes" is how the Compliance API reports a key without a needed scope. The body spells out both sides:

```json
{
  "error": {
    "type": "permission_error",
    "message": "Missing required scopes. Got: ['read:compliance_activities'] Needed one of: ['read:compliance_user_data', 'read:org_audit']"
  }
}
```

Here the key holds `read:compliance_activities`, and the request would be accepted with either `read:compliance_user_data` or `read:org_audit`.